**Q: I read `e.viewport.rows` in my Claude Code mod's `ui.render` hook, expecting it to always be there and to give my pane's height. Sometimes it crashes, and otherwise the number is too big. Why?**

Both expectations are off. `e.viewport` holds three fields: `columns`, `rows`, and `isFullscreen`. In the terminal and the Desktop app, it is absent until the app has measured its window, so your hook has to handle that case. In JavaScript:

```js
// inside the ui.render hook
const windowRows = e.viewport?.rows
```

In those two apps, `rows` is also the height of the whole window, which is why it exceeds your pane. For a `Pane` docked beside the transcript, where `e.props.placement` is `'dock'`, the rows available to your tree are in `e.props.scroll.bodyRows`.